A developer of a proposal-writing tool is wording the help page for a plan in which eligible business customers' requests to Claude aren't retained. His draft says that the arrangement covers everything about the customer, including the records that his company created to identify each one.

That sentence overstates it. On Claude Platform, those records are user profiles, whose IDs the product sends on requests for its end customers. Zero data retention (ZDR) offered to end customers applies to eligible customers' requests on the models that the company's terms cover. The user profiles themselves are outside ZDR.

He rewrites the page to promise ZDR for requests and leaves profiles out of that promise. For what happens to profile data, he reads Anthropic's explanation titled "What a user profile contains and how Anthropic uses it".